The platform team at a logistics company needs Claude Code for a codebase-wide migration, but the head of engineering doesn't want the support engineers starting runs that go on for hours. Such runs are Claude Code dynamic workflows, which let Claude carry large engineering tasks like migrations, audits, and bug hunts from start to finish in a single session. On a Claude Enterprise plan they are on for the whole organization by default, and one run can last for hours and use more tokens than a typical session.

Custom roles provide the per-group control. For members whose role is "Custom," the capability is additive: a role must grant it before they can use it. In Organization settings > Roles, grant Claude Code dynamic workflows in the platform team's role and leave it off in the support engineers' roles.